Anthropic's "Building Effective AI Agents" guide advises that an AI agent architecture should evolve with the needs of the organization running it. Its rule is to start simple, measure everything, and add complexity only when that complexity delivers measurable value. The guide defines the best architecture as the simplest one that meets today's requirements while providing a path to tomorrow's capabilities.